Designers at a landscape architecture studio upload planting plans to Claude, and superseded drafts keep slipping in. The studio's developer would like her own service to look at an upload and turn it away before it is kept.

For Claude Enterprise organizations, the only ones that can use Inference hooks, the fitting event is the file frame. It requires **Check files** to be on for the organization. Anthropic then sends a frame with `"type": "file"` for each file that a file check covers, before the file is stored. It reaches the AI security server, the studio's HTTPS service that answers allow or deny, as a signed `POST`, the same way the other frames do.

Anthropic waits for the server's response or for the verdict timeout to elapse. A file that no file check covers produces no file frame.